**Is a TLS failure in `doctor` always a firewall problem?**

*Our network sends outbound traffic through a forward proxy. The Claude Enterprise MCP tunnel client's `doctor` command gets through DNS and TCP but fails on TLS. I've been staring at firewall rules for an hour.*

Not always. Find out whether that forward proxy intercepts TLS. If it does, apply the fix for the error `certificate signed by unknown authority`. If nothing intercepts TLS, the firewall is the right place to look. A DNS or TCP failure from `doctor` has one path: compare your firewall rules with the outbound connections that the tunnel stack needs. Since those two checks pass for you, settle the interception question first.